Connecting BambooHR to Claude, through the BambooHR listing in the Claude marketplace, extends to hiring and to goals. For hiring, Claude can review applicants and see where each one sits in the pipeline. For goals, Claude can create or update goals and milestones. The listing places both alongside employee lookups, time off, and HR reports.